When will a decision arrive, and is anything still pending from you? After applying for Enterprise Frontier Safeguards (EFS), Anthropic's beta program, both answers are on the application's page in the Verification Portal, including questions to answer and steps to retry. The wait also has a use: if accepting the EFS terms is your plan, start working toward the program requirements, since satisfying them may not be quick.